**Q: I'm blind and just installed Claude Code. NVDA trips over all the boxes and spinners in the terminal. Is it usable at all?**

Yes. Claude Code has a screen reader mode that swaps its visual terminal interface for plain, linear text. The boxes, progress animations, and in-place redraws go away, and Claude Code prints labeled lines that a screen reader such as NVDA or VoiceOver reads in order. In this mode you can carry on a full conversation, approve tool permissions, and review output from start to finish.

The mode is opt-in, so you have to turn it on yourself. The quickest way to try it for a single session is:

```bash
claude --ax-screen-reader
```